# Worked example: resolving "Channels Claude can search" across scopes

In Claude Tag, the Claude app for Slack, **Channels Claude can search** determines where workspace search looks for messages. **All public channels**, the default, spans the workspace's public channels, including ones Claude hasn't been added to. **Only channels Claude is in** limits search to public channels Claude has been added to. Workspace and channel pages offer a third choice, **Inherit**.

An Owner of the Claude organization, the role that changing this setting requires, opens **Claude's access > Channels** and uses the **Channels** group on each page's **Advanced** tab. The result, for channels with no guests:

| Page | Value |
| - | - |
| **Slack** page | Never changed |
| Engineering workspace | **Only channels Claude is in** |
| `#backend` in Engineering | **Inherit** |
| `#research` in Engineering | **All public channels** |
| Sales workspace | **Inherit** |
| `#deals` in Sales | **Inherit** |

The most specific scope that sets a value decides: first the channel, then the workspace, then the **Slack** page.

- **`#backend`** has no value of its own, so Engineering's value applies. Search finds messages only in public channels Claude has been added to.
- **`#research`** sets its own value, which replaces the workspace's. Search covers public channels across the workspace even though Engineering is set to the narrower value.
- **`#deals`** inherits from Sales, which inherits from the **Slack** page. That page stays on **All public channels** until someone changes it, so search is workspace-wide.

The `#research` case shows that an override runs in either direction: a channel or workspace can widen what it would inherit as well as narrow it. Widening never brings private channels into workspace search.